**What should my provisioning script assert after it adds a grant credential to a vault?**

Compare the response with what you sent. For a `wag` credential, which self-hosted Claude Managed Agents uses for workload authorization grants (beta), the scope and the tenant that you sent must both come back. If either is missing or `null`, delete that credential and add it again, using the cURL request to `/v1/vaults/<vault_id>/credentials` or the `ant beta:vaults:credentials create` command with `auth` in the `--auth` flag. The check is needed because a loss can be silent: some `ant` releases drop `scope` from standard input with no error, and a credential without a scope leaves the access to the authorization server's rules.